Leila, a data engineer, notices that Claude took a wrong turn five messages ago, and she wants to jump back to that point in the conversation. Her company runs Claude Code cloud sessions on its own machines. She picks **Rewind to here** on the older message and gets "Can't rewind to this message".

The cause is the version on the self-hosted runner, the company-operated machine that runs her session. On a self-hosted runner with Claude Code before v2.1.246, **Rewind to here** fails with this error on every message except the newest one. The fix lies with the runners, so Leila asks whoever operates her organization's runners to upgrade them.